A backend developer connected a set of custom tools to his coding assistant weeks ago. He has seen no error messages since, and he assumes that means the connection works.

Michael Carpenter's experience at Twilio shows why that assumption deserves a check. In his Feature Factory project, an MCP server wrapped every Twilio API he could get his hands on, providing the tools the system was designed around. Carpenter says it had been silently failing since the day it was configured. Claude Code would spawn the server process, get EOF (an end-of-file signal) and quietly move on, with no error or warning.

The failure went unnoticed for 35 days, which meant thirty-five sessions of building and testing without that tool infrastructure. The fix Carpenter finally found was 53 lines of TypeScript.